**Q: My network is flaky, and sometimes a POST to Snowflake's SQL API v2 times out before I see a reply. Resending the same request is harmless, I think, since Snowflake will spot the duplicate?**

Not on its own. POSTs to the Snowflake SQL API v2 are not idempotent by default, according to the snowflake-api skill's reference in Anthropic's claude-tag-plugins repository. To get deduplication, send the `requestId` query parameter, a UUID, on the first attempt. On retries, send that `requestId` together with `retry=true`:

```
POST /api/v2/statements?requestId=...              # first attempt
POST /api/v2/statements?requestId=...&retry=true   # retries
```

Snowflake dedupes against the request ID for 24 hours.